Scoring an eval of Claude models means counting decisions in code, so each decision from an LLM judge (a second model that grades answers) has to arrive in a countable shape. Such a decision, made on a single answer, is a verdict. To fix its shape, include a JSON schema in the request that spells out the permitted fields and what each can contain, and the response then has to conform. The feature that provides this is called structured outputs.